**Experienced with the claude-for-legal plugins, but unclear on one boundary: does the corporate-legal matter-workspace skill decide where drafts get saved, or judge when looking across matters is OK?**

Both decisions sit outside it. On outputs, the matter-workspace skill does no auto-routing. It tells a substantive skill, meaning one that does the actual legal work, which matter folder is active; the substantive skill chooses where to write and what to put there. On reading across matters, the skill makes no judgment about whether that is appropriate. It reads the `Cross-matter context:` flag in the practice-level CLAUDE.md and obeys whatever value it finds, `on` or `off`.